# Chat and Cowork: conversation and delegation

Claude Chat and Claude Cowork put the same Claude to work under two different arrangements. In Chat, the person directs the exchange one message at a time. In Cowork, the person delegates: they state the goal, Claude carries out the work across their files and tools, and they return later to a completed result.

Cowork is the agentic option, meaning that Claude takes actions toward a goal as well as writing replies. It can run on the user's computer, and its work can span the files, browser and tools that the user has there.

The mechanism that drives Cowork is shared with Claude Code. Both are built on one agentic engine, a loop in which Claude plans the job, works across tools and checks what it has produced. The difference is the target. Claude Code points the loop at a codebase, and Cowork points it at a person's files and apps.

These arrangements give the user different roles and deliver different things. A Chat user takes part in each turn and receives text, which they read, copy or carry into another place. A Cowork user describes the job a single time, checks back, and finds either a finished file or an action that has been carried out.

A planning task shows the contrast. Someone who asks Chat how to structure a project summary gets advice to read and apply by hand. The same person, handing the job to Cowork with the relevant files, comes back to the summary document itself.